**Getting a stronger model's input during a Claude Code task**

Some points in a coding task carry more weight than others, such as the moment before Claude settles on one approach. At key moments like these, Claude can consult a second, typically stronger model. Claude Code calls that second model the advisor. Anyone planning to depend on it should note its status: the feature has been deprecated, and January 2027 is when it starts turning off.